Two volunteers at a community garden cloned the same Ruby chatbot onto new laptops, and each hit a different failure that seemed to involve missing settings. Both are running the Ruby client from the Model Context Protocol (MCP) "Build an MCP client" tutorial, where the two messages have separate fixes.

Rosa sees `Tool execution failed`. That one concerns a tool, so she should verify that the tool's required environment variables are set.

Arun sees `Anthropic::Errors::AuthenticationError`. That one concerns the key used to call Claude, so he should check that his `.env` file has a valid `ANTHROPIC_API_KEY`:

```
ANTHROPIC_API_KEY=your-api-key-goes-here
```

The client loads `.env` with `dotenv`, and the placeholder must be replaced by a real Anthropic API key from the Claude Console.